**The 36 check names for External Storage verification in the Claude API**

Thirty-six names are listed for the checks that a registered bucket can fail in the Claude API's External Storage beta, and more may be added. Among them are `bucket_empty`, `bucket_policy`, `public_access_block`, `ownership_enforced`, `object_lock`, `versioning`, `replication`, `lifecycle_rules`, `region`, `default_encryption`, `kms_key_refused`, `already_registered` and `assume_role`. Trust checks form another group:

```
trust_ingest_role
trust_read_role
trust_verify_role
```

All of these are values of the `check` field on `BetaExternalStorageFailedCheck`.